**Q: Right after I signed in to our Claude apps gateway, Claude Code showed `couldn't load your organization's managed settings`. Do I lose my conversation, and do I have to log in all over again?**

Claude Code handles this in one of two ways. It states the reason the managed settings (the configuration your organization delivers) couldn't be loaded, restarts in place, and picks your conversation back up. When an in-place restart isn't possible, for example in a background session, Claude Code ends the session instead. In that case it keeps your gateway sign-in.